While drafting a risk ranking for her team's AI agent, security engineer Dana files "instructions fetched from a server" next to "calling a function on a server", reasoning that both are just traffic to a remote system.

Those belong in different tiers under SEP-2640, the Model Context Protocol (MCP) Skills Extension (created 2026-04-23, status Final). The extension lets servers deliver Agent Skills, which are directories holding a `SKILL.md` and any supporting files, as MCP resources. Such a skill can do something a remote tool call does not: it can put bytes written by the server onto the filesystem of the host (the application running the agent) and then direct the model to execute them using host-side tools.

For that reason hosts MUST treat MCP-served skills as a higher-risk surface than remote tool invocation. Dana should rank them above remote tool calls.